`session.thread_status_terminated` and `session.thread_status_idle` can be the only sign on a Claude Managed Agents (beta) session stream that the server closed a subagent's tool call. A client should respond by dropping tracked calls with the same `session_thread_id`. It does so on every terminated event, and on an idle event only when `stop_reason.type` is something other than `requires_action`. In TypeScript, with `calls` as the map of tracked calls:

```typescript
function dropThread(threadId: string) {
  for (const call of calls.values()) {
    if (call.session_thread_id === threadId) calls.delete(call.id);
  }
}

switch (event.type) {
  case "session.thread_status_idle":
    if (event.stop_reason.type !== "requires_action") dropThread(event.session_thread_id);
    break;
  case "session.thread_status_terminated":
    dropThread(event.session_thread_id);
    break;
}
```